A vendor sells help-desk software that customers connect to Claude through whichever cloud they already use. The code holds a lookup table of model names per cloud, with slightly different spellings for Claude Haiku 4.5. The team wants to know how many new spellings Claude Haiku 5.5 will add.

For four of those platforms, one string covers it. Claude Platform on AWS, Microsoft Foundry, and both kinds of Claude Models on Google Cloud (Anthropic managed and Google managed) use `claude-haiku-5-5`. The old entries map as follows:

| Platform | Claude Haiku 4.5 | Claude Haiku 5.5 |
| --- | --- | --- |
| Claude Platform on AWS | `claude-haiku-4-5` | `claude-haiku-5-5` |
| Microsoft Foundry | `claude-haiku-4-5` | `claude-haiku-5-5` |
| Google Cloud, Anthropic managed | `claude-haiku-4-5-20251001` | `claude-haiku-5-5` |
| Google Cloud, Google managed | `claude-haiku-4-5@20251001` | `claude-haiku-5-5` |

Amazon Bedrock is listed separately from Claude Platform on AWS and has different IDs, so its rows stay distinct in the vendor's table.